**Q: Every shortcut in Claude Code is remappable, right? I'd like to swap Enter and Escape for other keys on the slider that `/effort` shows.**

Not those two. On the effort slider, Enter and Escape can't be rebound, so they stay as they are whatever you put in `~/.claude/keybindings.json`.

The slider does have its own keybinding context, `EffortSlider`. A context names the part of Claude Code where a block of bindings applies, and this one covers the slider that opens when you run `/effort` with no arguments. An `EffortSlider` block lets you change the keys for the slider's own actions, such as `effortSlider:thisSessionOnly` (v2.1.257 or later) or `effortSlider:decreaseEffort` and `effortSlider:increaseEffort` (v2.1.284 or later).